ISO/IEC 42001:2023 covers AI Management Systems, and Anthropic maintains this credential for its commercial products, such as Claude for Work and the Anthropic API. It is one of four credentials on Anthropic's list, the other three being a HIPAA-ready configuration with a BAA available, ISO 27001:2022 for Information Security Management, and SOC 2 Type I & Type II.